**Accept terms** on the Enterprise Frontier Safeguards (EFS) card reaches further than the workspaces you intend for the beta on Claude Platform on AWS. Accepting turns on the Compliance API, which starts recording activity, for your organization. It does the same for any other eligible organization linked to your Verification Portal profile. Accepting also enables an Organization Admin to turn off Anthropic Human Review.